Problem-centric decomposition divides a multi-agent system by type of work: one agent writes features, another writes tests, and a third reviews code. Anthropic's January 2026 article "Building multi-agent systems: When and how to use them" labels it often counterproductive. The arrangement creates constant coordination overhead, and each handoff between agents loses context. The test-writing agent does not know why certain implementation decisions were made, and the code reviewer lacks the context of the exploration and iteration that produced the code.